The `v2/main` branch of the `modelcontextprotocol/inspector` repository is where the Inspector V2 Working Group plans to merge Inspector Core, the shared-code layer behind every front-end of the new Model Context Protocol (MCP) inspector. The group's charter gives this step an end-of-Q2 deadline and attaches a second condition: Inspector Core must also work end-to-end with the Web UI, the browser-based inspector built on Mantine and TypeScript.